**Q: What's inside `slack_grid_channel` on the Anthropic provider's Slack workspace resource? I expected some ID field at the top and don't know where to look.**

The block holds exactly one read-only attribute, `slack`, and the identifiers are nested inside it. In the `anthropic_beta_claude_tag_slack_workspace` resource of the Anthropic Terraform provider (public beta), `slack_grid_channel` is one of the settings levels listed under `sources`, the attribute that reports where each setting comes from. Its `slack` attribute contains Slack's own identifiers for the channel under another workspace. The layout is identical for `enabled`, `environment_id` and `guest_policy`:

```
sources.enabled.slack_grid_channel.slack
sources.environment_id.slack_grid_channel.slack
sources.guest_policy.slack_grid_channel.slack
```

This differs from the `slack_channel` level, which exposes `slack_channel_id` (starting with `slch_`) directly.